A drawing revision does not invalidate all of a part's job history, only the history of operations it affected. Where the change left an operation alone, the older actuals stay at rung 2 (closed-job actuals) with a label giving the revision they ran at. Where the revision history shows a change to what the operation cuts or holds, they lose their standing as basis and serve as a cross-check. Anthropic's Claude for Manufacturing plugin applies this rule through the hours ladder of its `quote-build` skill.